Upgrading a computer use app to a newer model can break it on Anthropic's Google Cloud platform if the tool version stays the same. On Claude Models on Google Cloud (Anthropic managed), Claude Sonnet 5.6 and Claude Opus 5.6 refuse `computer_20251124`. So do Claude Mythos 5.2 and Claude Fable 5.2, for which Amazon Bedrock is the only place that doesn't reject it. The set of accepted versions is otherwise unverified there, so test other combinations. The replacement to use is `computer_toolset_20260801`.